# Support playbook: customer questions about linking a Claude organization

These replies are for support staff at a company whose product uses Linked billing, the beta Claude Platform OAuth feature that bills Claude API usage to a customer's own Claude organization. They apply once engineering has verified the link and the bill with a test customer and published the OAuth app, which is the step that lets real customers link.

**"I clicked the link button, but I can't approve."**
Approval takes a person with the Admin or Billing role in the customer's Claude organization. Ask who holds one of those roles and have that person go through the flow.

**"How do I know I'm connecting the right accounts?"**
Two accounts are involved. Our product names the account being linked beside the button. The approval page displays the Claude account in use, and the customer should check it before approving.

**"Your app says I'm linked. Is billing running?"**
Don't promise that. Linking can complete before Anthropic is able to bill the organization, for example when billing hasn't been set up there. That is why our screen says "linked" after the code exchange and makes no claim about billing.

**"What will I be charged for?"**
Only the Claude usage that the customer and their users cause in our product.

**"Where can I watch the spending?"**
Point them to the Linked platforms page in the Claude Console, https://platform.claude.com/keys/linked-platforms. It shows our app's spend this month against their cap, within about a minute, to members of their organization with the Admin or Billing role. Our API logs can't settle who paid from the response alone, because a successful billed request returns a normal response that doesn't name the payer.